**My traces suddenly show spans for Anthropic calls. Did the SDK start doing that by itself?**

I bumped the google-cloud-sdk package from the Anthropic TypeScript SDK repo, and now extra spans appear next to my own. I didn't add any instrumentation. What happened?

That is the native OpenTelemetry tracing that version 0.1.0 (2026-10-14) of the google-cloud-sdk package in anthropics/anthropic-sdk-typescript added to the client. OpenTelemetry is a tracing framework, and a span is one recorded operation within a trace. The condition is that your app registers a global tracer provider. When it does, the SDK uses that provider to create spans after you upgrade, and those spans are exported together with your other traces. To stop it, pass `openTelemetry: false` to the client or set `ANTHROPIC_OPEN_TELEMETRY=false`.